**Where an organization's custom classifier goes**

Organization-wide Claude Approvals rules that depend on a custom classifier need it stored in the config repository, `claude-config`, in the folder `.claude/classifiers/<name>/`. How to refer to it depends on where the reference is written. From any other repository's policy file, the form is `org/<name>`. Inside the organization policy, which sits in the same repository as the classifier, the form can be `repo/<name>`.